**I assumed an older server would just ignore config it doesn't recognize. Can I leave `agent_identity.wag` in place when I roll self-hosted Claude Managed Agents back to 0.17?**

No, it won't be ignored. Releases 0.17 and earlier of self-hosted Claude Managed Agents don't have workload authorization grants (WAG), the beta feature in which your server signs a grant for an agent and trades it for an OAuth access token. Such a release can't start if `agent_identity.wag` is set, so remove the setting before you start it.

Expect the feature itself to be gone as well. On 0.17 or earlier, your server can't use grants to get tokens for agents that call protected MCP servers.